Breaching certain contract terms can result in specific records being preserved under Anthropic-managed encryption rather than under your customer-managed encryption key (CMEK). This is one of three narrow grounds for such preservation, next to legal retention requirements and exigent risk of serious harm. For a customer with another applicable agreement with Anthropic, that agreement's equivalent terms count too. The provision named for this purpose is Section D.4 of Anthropic's Commercial Terms of Service.